When a team wants Claude Code's commands sandboxed but still able to write build output and reach npm, it grants those exceptions in the `.claude/settings.json` committed at the top of the repository. A writable build directory goes in `allowWrite` under `filesystem`. Domains to pre-allow, here npm and example.com, go in `allowedDomains` under `network`. Both sit inside the `sandbox` key next to `"enabled": true`:

```json
{
  "sandbox": {
    "enabled": true,
    "filesystem": { "allowWrite": ["/tmp/build"] },
    "network": { "allowedDomains": ["registry.npmjs.org", "*.example.com"] }
  }
}
```